A documentation-lookup agent is supposed to stay on a company's help site. The developer restricted addresses to that domain, yet logs show the browser on an outside forum after Claude clicked a link in an article. The check was never consulted for that page.

In the beta browser toolset of Anthropic's Python and TypeScript SDKs, the URL policy (`url_policy`, or `urlPolicy` in TypeScript) is called only for `navigate` calls. Pages reached another way never pass through it, including a clicked link or a redirect. The requests a page makes on its own are invisible to it as well. To cover those cases, intercept requests in the driver, the developer-supplied code that operates the browser. The URL policy can stay for `navigate`, with the driver's interception handling the remaining traffic.